**Briefing: five critical gotchas in the Zoom Video SDK for Linux**

Anthropic's knowledge-work-plugins repository includes a partner-built Zoom plugin for Claude. Its video-sdk/linux skill covers the Zoom Video SDK for Linux, a C++ library, and marks five problems as critical:

1. Linux has no Canvas API.
2. PulseAudio is required for audio.
3. The SDK depends on its own bundled Qt5 libraries.
4. Raw data calls for heap memory mode.
5. Headless environments need virtual audio.

The first item shapes the video side of an application. On Windows and Mac, the Canvas API gives developers video that the SDK renders for them. The skill says the Linux SDK lacks that API, so a Linux developer must use the Raw Data Pipe and write the rendering code personally.

Working with raw data brings in the fourth item. The skill's instruction is to always choose heap mode, and it sets all three raw data fields of the initialization parameters, for video, screen share and audio, to the same value:

```cpp
init_params.videoRawDataMemoryMode = ZoomVideoSDKRawDataMemoryModeHeap;
init_params.shareRawDataMemoryMode = ZoomVideoSDKRawDataMemoryModeHeap;
init_params.audioRawDataMemoryMode = ZoomVideoSDKRawDataMemoryModeHeap;
```

For reference code, the skill names three sample repositories. Raw audio and video capture is shown in zoom/videosdk-linux-raw-recording-sample. Two others cover user interface toolkits: tanchunsiong/videosdk-linux-qt-quickstart demonstrates Qt6 UI integration, and tanchunsiong/videosdk-linux-gtk-quickstart demonstrates GTK3 UI integration.